**I heard Banner Health's cancer-care pilot of BannerWise has handled more than a thousand clinical notes. Does that check out?**

It does. According to Anthropic's case study on Banner Health, the oncology pilot had processed over 1,400 clinical notes since June 2025. BannerWise is Banner's enterprise AI platform, powered by Claude Sonnet 4.5, and in oncology it helps physicians and medical scribes prepare charts by synthesizing patient records into documentation. The count of over 1,400 notes reflects the pilot's total at the time the case study was written.